Checkpoint publication controls when an inclusion proof becomes available in the Access Transparency transparency log (beta, Compliance API). Anthropic publishes a new checkpoint, a signed commitment to all entries so far, whenever your organization's log grows. `GET /inclusion` can prove that an event is in the log only after some checkpoint covers that event's position, which normally happens very shortly after the event appears. Until then the endpoint answers `404`, and the right response is to try again after a short delay.